Can an Anthropic organization's usage and cost figures be fetched without writing HTTP requests by hand? Yes, through the Usage and Cost Analytics API, which the SDKs expose under these accessors:

```text
client.beta.organization.analytics.usage
client.beta.organization.analytics.cost
```

The answer differs for the Admin API's older reports. Those are legacy yet still supported, and the SDKs leave them out, so raw HTTP is the way to call `GET /v1/organizations/usage_report/messages` and `GET /v1/organizations/cost_report`.